**I'm new to the Compliance API's Security posture daily check. Once I create a placeholder for an attestation that has no feed event, what goes in it, and is it frozen afterward?**

It keeps changing. This is a row 10 placeholder, the stand-in for an attestation that the endpoint shows but your SIEM has no matching activity for. Build it from the response entry and mark it as having no activity. In the check's decision table, treat it as an `attested` activity at the entry's `attested_at`, with the value that pairs with its `status`, if any does; `attested_completed` pairs with `completed`, for example.

Every run that shows the attestation updates the placeholder's `status` and `state`. When an activity arrives whose `created_at` equals that `attested_at`, the activity replaces the placeholder.